**Picking up a local Claude Code session on another device**

Suppose a Claude Code session is running locally and you need to leave your desk, but you want to keep going from your phone, or from a browser on a different device. Claude Code sessions aren't tied to a single surface, and the best option for this particular move, from a local session to another device, is the feature named Remote Control.